**Producing the question-answer pairs to grade**

Grading a prompt requires actual responses to score. To get them, a developer takes one sample question, inserts it into the prompt template, sends the finished prompt to Claude and keeps the reply; "What's 2+2?" might be stored with "2 + 2 = 4". Doing the same for every question in the evaluation dataset yields a full set of question-answer pairs. In the five-step prompt evaluation workflow, this is step 3, named "feed through Claude".